**An agent's memory edits vanished after `terraform apply`**

Notes that a Claude Managed Agents agent saved in a memory document during a session can be overwritten when a Terraform configuration also manages that document's content. Decide who owns each document. Where the agent is the owner, tell Terraform to disregard differences in `content`. With the Anthropic Terraform provider, that means a `lifecycle` setting on the document's `anthropic_beta_memory` resource:

```hcl
lifecycle { ignore_changes = [content] }
```